The QuickDesign skill has Claude present three choices through `AskUserQuestion` when a user wants ads from a brand that Spy Brands, QuickDesign's competitor ad library, does not contain:

```
Brand X isn't in the Spy Brands library yet. How should we proceed?

  (a) Add it now — research the brand's Facebook page, register, scrape
      the first batch of ads (~10s). Recommended.
  (b) Try a different spelling — re-search with variants.
  (c) Skip — pick a different brand or abort.
```

Adding the brand is the recommended option, but the user makes the decision.